Anthropic's clinical-trial-protocol skill lists common validated instruments as examples for the efficacy assessments in protocol Section 8.1, and tells Claude to use those appropriate for the indication. Its quality-of-life examples are EQ-5D-5L, EORTC QLQ-C30 and SF-36. For functional assessment it names Karnofsky, ECOG and the Barthel Index, and for cognition MMSE and MoCA. The imaging criteria it offers are RECIST v1.1 for solid tumors and Lugano for lymphoma.